**Q: `claude plugin eval` refuses to run and complains about my git version. What does it need?**

It needs git 2.31 or later. Claude Code 2.1.283 (September 25, 2026) changed `claude plugin eval` to require that version when git is installed. A run on an older git is refused, with a message that names the version.

Note the condition: the requirement applies when git is installed on the machine. Since yours has an older git, upgrade it to 2.31 or later and run `claude plugin eval` again. If the command ran on this machine before you updated Claude Code, the check added in 2.1.283 explains the new refusal.